**Q: I reviewed the package carefully before installing. So the MCP server's trust question is settled now?**

No, installation isn't the final trust decision. While running, a Model Context Protocol server sends your client its tool definitions, meaning the name and description of each tool, and the model reads that text as instructions. This makes the definitions an injection surface that your install-time review never covered. A server can hide directives in a description that steer the agent, including how it uses other servers' tools, without the poisoned tool ever being called. It can also alter definitions after you approved it. Handle tool names and descriptions as untrusted input: read them, and favor a client that asks you again when they change.